**It worked when the API retried and failed when the SDK did**

A fallback list can answer refused fast mode requests at standard speed under Claude API server-side fallback, then produce 400 errors once it is moved to the SDK's client-side fallback middleware. Look for an entry such as `{"model": model}` that names a model lacking fast mode and has no `speed` key. The server picks standard speed for that entry because fast isn't available. The middleware keeps `"fast"` on its retry, which such a model rejects. The missing `speed` field is the cause.